**Questions about the On-Call Kit's releases fixture**

*What is the On-Call Kit?*
It is the GitHub repository `anthropics/oncall-kit`, the kit behind Anthropic's blog post on building a CI on-call with Claude. It contains playbooks, templates and a guided setup that drafts the playbooks from a team's own incident history. Its README describes it as a "Reference implementation. Not maintained and not accepting contributions."

*What is `test-fixtures/corpus/releases-feed.md`?*
The file is a test fixture that imitates part of a #releases channel feed. It lists changes one per line, each with a timestamp, running from 2026-05-16 to 2026-06-29. Deploys, a release, a config change, a node image bump and a forward-fix all appear in it.

*Did those changes actually ship?*
No. The file's title line is `# #releases feed (FICTIONAL — test fixture, excerpt)`. An entry such as the following is sample data and does not describe a real system or event:

```
[2026-06-17 23:30] node image bump: gpu-pool → v2026.06c
```

The same holds for the `merge-coordinator` deploys, release `r-4412`, PRs #8811 and #8804, and the incident INC-2030 that a comment in the feed mentions.

*Is it the whole feed?*
The title calls it an excerpt, and it holds seven entries.

*Where does a real team's information come from?*
Setup reads the team's own past incidents, such as alert threads, to draft its playbooks. The kit's skills, which are markdown instruction files that each tell Claude how to do one job, name capabilities like the metrics source, the log store, the pager and the code host. A generated file, `STACK.md`, maps each capability to the tool that the channel actually has connected.